**Deciding whether the GetWhys plugin for Claude fits a task**

Three questions help settle whether GetWhys, a plugin in the Claude marketplace on claude.com, applies to a piece of work.

*Is the task a go-to-market task?* Go-to-market is often shortened to GTM, and the plugin's skill carries that abbreviation in its name, validate-gtm-output. The skill's description directs its use for any GTM task or question and lists four areas: marketing, sales, product, and customer-facing work. A sales question falls within that stated scope, and so does a product question, even though the plugin's headline summary mentions only marketing, sales, and go-to-market work.

*Should the result rest on what buyers said?* According to its marketplace listing, GetWhys exists to ground work in what real buyers said. It does this with the user's own GetWhys interviews, personas, and messaging frameworks. The description of validate-gtm-output names the same three kinds of material and adds a fourth, brand voice.

*What comes with the plugin?* The listing shows two included items:

| Component | Type | What it does |
|---|---|---|
| Getwhys | Connector | Connects to api.getwhys.io |
| validate-gtm-output | Skill | Grounds go-to-market work in real buyer interviews, personas, brand voice, and messaging frameworks from GetWhys |

As an example, a marketer drafting campaign copy who wants it based on the buyer interviews and personas held in GetWhys has a marketing task, which is one of the four areas that the validate-gtm-output description covers.